**Q: I'm about to delete the thinking-block branch from my response parser, since our Claude Sonnet 5.5 agent now runs with `between_tools` and thinking is off. Safe?**

Keep that branch. With `thinking: {"type": "between_tools"}`, Claude Sonnet 5.5 does not think before responding, but the short updates that it writes between tool calls still come back as thinking blocks. An agent that makes tool calls can therefore see thinking blocks in its responses even though up-front thinking is off. This matters when you resend history too: with tool use, the Claude API expects every `thinking` and `redacted_thinking` block from the assistant turn to be passed back exactly as received, and a mismatch can produce a 400 `invalid_request_error`.